**What the Agent Platform login wizard asks for**

To reach Claude through your own Google Cloud project, Claude Code needs to know which project to use, which region, and how you sign in to Google Cloud. On Claude Models on Google Cloud (Google managed), the login wizard labeled Google Vertex AI collects all three. Supply the project ID, enter `global` for the region, and answer the authentication question with Application Default Credentials from `gcloud`. That sign-in is separate from the gcloud CLI's own login (`gcloud auth login` or `gcloud init`).